Authentication for an agent's Model Context Protocol (MCP) servers is supplied per session in Claude Managed Agents (beta), so each session can use its own credentials. The developer first registers a vault, a collection of credentials, and then lists its ID in the request that starts the session. With the Python SDK:

```python
session = client.beta.sessions.create(
    agent=agent.id,
    environment_id=environment.id,
    vault_ids=[vault.id],
)
```

The parameter doing this work is `vault_ids`, spelled `vaultIds` in Java, `vaultIDs` in PHP, `VaultIds` in C# and `VaultIDs` in Go.